The HIPAA configuration for Claude Code (local mode) and Claude Cowork (local mode) on Claude Enterprise removes several features that send session content out of those products. Unavailable while it is applied are publishing and sharing artifacts (including public links), session transcript export from Claude Desktop, uploading files from a Claude Code session to a member's Claude account, feedback, bug reports, ratings and surveys, and crash and error reports to third-party tools. OpenTelemetry export stays available, although Anthropic's Business Associate Agreement (BAA) does not cover it.